**A start-up script that drops a variable**

Bea's platform team starts Claude Code on its Linux servers through its own launcher script, which clears most environment variables. The servers run with `vm.overcommit_memory` set to `2`.

This matters for SSH remote sessions, where Claude Desktop runs Claude Code on the host. With Claude Desktop 18.57950.2 or later, Claude Code may fail to start under that setting. There, Claude Desktop sets `BUN_JSC_structureHeapSizeInKB=524288` so that Claude Code reserves less memory, and a launcher on that host must pass the variable on. Bea adds it to the variables that her script keeps.

If the launcher runs its own copy of Claude Code, or locates Claude Code itself, she sets the variable in the launcher before updating that copy:

```bash
export BUN_JSC_structureHeapSizeInKB=524288
```